**Do get, update and delete all return the same credential type?**

*I'm wrapping the Claude Tag bundle credential calls from the Anthropic Go SDK in one helper, and I typed every result as `*anthropic.BetaClaudeTagBundleCredential`. Is that right for all three?*

It is right for two of them. On the beta resource `client.Beta.Organization.ClaudeTag.Bundles.Credentials`, `Get` and `Update` return `*anthropic.BetaClaudeTagBundleCredential`, but `Delete` returns a different type, `*anthropic.BetaClaudeTagDeletedBundleCredential`. All three take a `credentialID` string after the context and address `/v1/organizations/claude_tag/bundles/{bundle_id}/credentials/{credential_id}`: `Get` with GET, `Update` with POST and `Delete` with DELETE.

```go
// params is an anthropic.BetaOrganizationClaudeTagBundleCredentialDeleteParams
deleted, err := client.Beta.Organization.ClaudeTag.Bundles.Credentials.Delete(ctx, credentialID, params)
// deleted is *anthropic.BetaClaudeTagDeletedBundleCredential
```

Give the delete path in your helper its own result type.